# Questions and Answers: What Follows the ID in Anthropic's Organization API

Several paths in Anthropic's beta Organization API add one more segment after a resource's ID, such as `/disable`, `/revoke`, `/validate`, `/archive` or `/workspaces`.

**An API key should be off for now but may be needed again. Which call fits?**
Disable API Key, `POST /v1/organizations/api_keys/{api_key_id}/disable`, fits. The key stays off until `POST /v1/organizations/api_keys/{api_key_id}/enable` turns it back on.

**Can a revoked API key be brought back?**
It can't. Revoke API Key, `POST /v1/organizations/api_keys/{api_key_id}/revoke`, turns the key off for good. Disabling can be reversed, but revoking can't be undone.

**What does `/validate` do for an external key?**
`POST /v1/organizations/external_keys/{external_key_id}/validate` is the Validate External Key endpoint. It validates an external key config against the customer's KMS (key management service).

**How do the paths for updating and archiving a federation issuer differ?**
Sending `POST /v1/organizations/federation_issuers/{federation_issuer_id}` updates the issuer. Appending `/archive`, as in `POST /v1/organizations/federation_issuers/{federation_issuer_id}/archive`, archives it. Neither call accepts an Admin API key, since both require an OAuth access token with the `org:admin` scope.

**What is `/workspaces` on a federation rule for?**
The path `/v1/organizations/federation_rules/{federation_rule_id}/workspaces` serves two endpoints. A `POST` calls Add Federation Rule Workspace, which adds a workspace to the rule. A `GET` calls List Federation Rule Workspaces, which lists the rule's workspaces. These two also need an `org:admin` OAuth access token in place of an Admin API key.